Tomasz maintains two dozen long procedure files for an engineering agent and wonders whether all of that text gets pulled in the moment a session starts. He also wants to know which setting decides where the files are read from, since his team ships both Python and TypeScript services.

If the procedures are Agent Skills, meaning `SKILL.md` files in their own directories, the Claude Agent SDK handles them in two steps. Once filesystem settings load, it discovers skill metadata at startup from the user and project directories. A skill's full content loads later, when Claude invokes that skill. The filesystem locations it reads are governed by one option, spelled differently per language:

```python
setting_sources=["user", "project"]  # Python
```

```typescript
settingSources: ["user", "project"] // TypeScript
```